Code that targets Amazon Bedrock uses `AnthropicBedrockMantle` for `bedrock-mantle`, and either `AnthropicBedrock` or the Bedrock SDK for `bedrock-runtime`. Pointing a project at Claude Platform on AWS calls for another client. A Go project uses `anthropicaws.NewClient()`, Java uses `AwsBackend`, Rust `aws::Client`, Ruby `Anthropic::AWSClient`, PHP `Anthropic\Aws\Client`, C# `AnthropicAwsClient` and TypeScript `AnthropicAws`. These are the language-specific forms of `AnthropicAWS`, a client that is in beta.